Some proposals for the Model Context Protocol (MCP) are motivated mainly by the fact that current models struggle without the proposed addition. For these, the evaluation asks whether models will outgrow the need sooner than the protocol can shed the extra weight. That test comes from "capability over compensation," the MCP design principle that avoids permanent structure for limitations likely to be temporary.